Notes in Dmitri's writing app are stored as database rows, yet users arrange them in folders and subfolders. He wants an AI client to browse them by path and wonders whether he must first export everything to disk.

No export is needed. In the Model Context Protocol (MCP), specification version 2026-07-28, the `file://` URI scheme identifies resources that behave like a filesystem, and those resources do not need to map to an actual physical filesystem. A resource is data that an MCP server shares with clients under a unique URI, so Dmitri's server can describe a database row this way:

```json
{
  "uri": "file:///drafts/chapter1.md",
  "name": "chapter1.md",
  "mimeType": "text/markdown"
}
```

One obligation comes with the scheme. When serving `file://` resources, servers MUST sanitize file paths to prevent directory traversal attacks, so Dmitri's code cleans each requested path before looking anything up.